`updated_at`, a read-only attribute of the Anthropic Terraform provider's `anthropic_beta_claude_tag_slack_channel` resource, is the time at which Claude Tag's record of the Slack channel last changed. It moves on every change to a setting. It can also move when something changes that no response holds, so a later value says to read the channel again and does not show that a setting changed. Attaching or detaching a Bundle does not by itself move it.